# Briefing: Company Pages and Pitch Materials in the Investment Banking Plugin

**Subject.** This briefing covers the presentation tools in the Investment Banking Plugin from Anthropic's anthropics/financial-services repository, and how they differ from nearby deal documents.

**Where presentations fit.** Presentations is one of the plugin's three feature groups and consists of strip profiles and pitch decks with branded templates. The second group, Deal Materials, holds CIMs (Confidential Information Memorandums), teasers, process letters and buyer lists. The third, Transaction Support, holds merger models, deal tracking and data packs.

**The two presentation skills.** The strip-profile skill creates information-dense company profiles intended for pitch books. The pitch-deck skill takes pitch deck templates and populates them with data.

**The strip profile command.** Running `/one-pager [company]` yields a one-page strip profile for a pitch book. It is a single slide made from a PPT template, and it respects that template's margins and branding. Its four quadrants are Overview, Business, Financials and Ownership.

**A second one-page output.** `/teaser [company]` also produces one page about a company, but the result is an anonymous company teaser, and teasers belong to Deal Materials. A banker who wants a pitch book profile uses `/one-pager`, and one who wants an anonymous page uses `/teaser`.

**A related company command.** `/buyer-list [company]` takes the same kind of argument and builds the universe of strategic and financial buyers for that company.

**Caution.** The repository disclaims investment, legal, tax and accounting advice, and users are responsible for verifying outputs.